**All our inference is on Amazon Bedrock. Do we even need a Claude API organization?**

*Q:* Our end customers will apply to Anthropic for zero data retention (ZDR). I figured we could skip the Claude API entirely, accept the terms today, and sort out the rest later.

*A:* You need the organization, and the terms should wait. Even when you use a cloud platform, you create the user profiles and the enrollment links (the links that end customers apply from) in an organization on the Claude API. That organization must be set to **Customer use** and have no HIPAA readiness; if you have none, ask your account team. Contact the account team before accepting the **Platform Zero Data Retention terms** too, because they might need to set up access first.